**Q: I skimmed the Slack bot quickstart and it looks like there's no database and no connection kept open. Did I read that right? How does it know which thread to answer in?**

You read it right. Managed Agents: Slack, in Anthropic's claude-quickstarts repository, is a Slack bot backed by a Claude Managed Agent and built as a stateless webhook bridge, with no database and no long-lived connection. An `@mention` creates a Managed Agents session, and the channel and thread are stored in that session's metadata. The `session.status_idled` webhook later reads the metadata back and posts the reply in-thread.